**We already push Claude Code managed settings to our laptops. That's the same thing as the Claude Desktop policy, right?**

No, they are two separate sets of settings. The Claude Desktop policy is what your device management tool installs for the Claude Desktop app, as a configuration profile on macOS or registry values on Windows. It holds keys such as `isLocalDevMcpEnabled`, `isDesktopExtensionEnabled` and `otlpContentCapture`.

Claude Code's managed settings also apply to Cowork, because Cowork runs Claude Code on the member's computer. When you prepare Cowork (local mode) for the HIPAA configuration on Claude Enterprise, consider both. As an example of the split, `cleanupPeriodDays`, which controls how long a computer keeps Cowork tasks, is a Claude Code managed setting rather than a Claude Desktop policy key.